**What is `organization_binding_mismatch` telling me?**

*It appeared in a response after I added a beta header, and I can't tell whether something failed.*

Your request succeeded, but the API dropped a thinking block from it. Blocks produced by Claude Fable 5.2 or Claude Mythos 5.2 work only in the account that produced them or in a linked account, so a block sent from any other account is removed before it reaches the model. With the `thinking-binding-controls-2026-08-01` beta header, the response reports each such block in `input_transformations` with `reason: "organization_binding_mismatch"`. This reporting applies on the Claude API and on Claude Models on Google Cloud (Google managed). Read that field to see which blocks the model never received.